With the Linux host ready, a developer at a flower wholesaler needs two identifiers for the deployment that will connect claude.ai to an auction-schedule MCP server. He doesn't have them and isn't an Owner of the organization.

Those values come from someone who is. In Claude Enterprise, an Owner or Primary Owner creates the MCP tunnel in claude.ai by going to **Organization settings > Tunnels** (https://claude.ai/admin-settings/tunnels) and clicking **Create tunnel**. The organization must already have access to MCP tunnels. The name deserves a moment's thought, since it can't be changed later.

The Owner then copies two values and gives them to the developer. The **Tunnel ID** starts with `tnl_`, and the **Domain** looks like `abc123.tunnel.anthropic.com`. The tunnel's tokens travel separately, through the organization's secrets manager.